Pairwise comparison asks an LLM judge (a model acting as grader) to weigh two responses, A and B. In a Claude Platform eval, two safeguards govern how the pair is presented. Against position bias, randomise per case which response is A and which is B, or score both orders and average the results. Against label deference, never disclose which response is the "reference", "baseline" or "human" one.